**What does "organizations with restricted changes" mean for Claude Tag Bundles? Who falls under it?**

It's a category of organization in the Claude Tag API, which is in beta and available to Claude Enterprise organizations only. Organizations that store data outside the US are included in it, though they aren't necessarily the only members.

The label matters for plugins. A Claude Tag Bundle gives Claude tools in the Slack channels and workspaces it's attached to, and it can load plugins that bring skills, hooks, and MCP servers. Some organizations with restricted changes can't add plugins to a Bundle. Removals deserve care too: such an organization might be unable to add back any plugin that it takes off a Bundle.